**What order-by values are defined for the Claude API's beta organization usage analytics? I'm writing a client and want the exact strings.**

The beta endpoint `GET /v1/organizations/analytics/usage` ("Get Token Usage By Dimension"), which gets token usage across a date range broken out by dimension, has a type called `BetaAnalyticsUsageOrderBy`. Its value is one of five strings:

- `"output_tokens"`
- `"requests"`
- `"time"`
- `"total_tokens"`
- `"uncached_input_tokens"`

Three of the five name token quantities: `"output_tokens"`, `"total_tokens"` and `"uncached_input_tokens"`. The remaining two are `"requests"` and `"time"`. All five are lowercase, and the multi-word values join their words with underscores.